Suppose a job of several thousand prompts went to the Claude Message Batches API with the wrong instructions in it, and the team wants it stopped. In Python, the fix needs only the batch's ID. The response is a batch object whose `processing_status` is the string `"canceling"`, spelled with one l. The SDK call that produces it is `client.messages.batches.cancel(message_batch.id)`.

```python
response = client.messages.batches.cancel(message_batch.id)
print(response.processing_status)  # "canceling"
```

Here `client` is an `anthropic.Anthropic()` instance and `message_batch` is the object returned when the batch was created.